**Preparing a payroll run for owner approval**

A small business owner who needs hours totaled and a pay run assembled, but who wants to sign off on every line before a dollar is paid out, is the intended user here. Timesheets can come from three places: Gusto, QuickBooks Payroll or a spreadsheet upload. Regular, overtime and paid-time-off hours are summed per person. The skill that does this is payroll-prep, which Anthropic publishes in the small-business plugin of the anthropics/knowledge-work-plugins repository on GitHub.